**Q: How do I get a git repo with a few commits into the workspace before an eval case starts?**

Write a Bash script that builds it, save it in the case directory, and name it under `context.scaffold_script` in the case's `case.yaml`. The same approach works for plain fixture files. Claude Code's `claude plugin eval` command (v2.1.269 or later) skips the script unless you add `--scaffold`:

```yaml
schema_version: "1.1"
name: changelog-from-diff
context:
  scaffold_script: fixture.sh
```

```bash
claude plugin eval . --scaffold
```

Be careful with that flag. The script executes as you, outside the sandbox that the agent under test runs in. Reserve `--scaffold` for suites written by you or your organization.